**Q: My team is picky about what "shipped" means, and we phrase discussion prompts a particular way. Do I have to re-explain that to Claude Cowork each sprint?**

You can avoid the repetition by creating a project from your retro working folder in Claude Cowork. The working folder is where you keep the retro template, the running action-items list and last sprint's retro. Once it is a project, your team's definition of "shipped" and its discussion-prompt style carry over every cycle. The folder gives Claude the format and a place to write the retro and on-call handoff, and the project keeps those team conventions in place from one sprint to the next.